**If the upgrade from self-hosted Claude Managed Agents 0.14.0 disables something that my agents rely on, like fetching pages, I'll at least get an error. Won't I?**

Not always. After an upgrade from 0.14.0 or earlier, the web tools `web_search` and `web_fetch` are off by default, and agents react in one of two ways:

- An agent that names either tool and leaves that tool on can't start sessions.
- Other agents lose the tools with no error at all.

The second case is the one to plan for, since nothing tells you that searching and fetching have gone away. If any of your agents use `web_search` or `web_fetch`, turn on web tools for the deployment as part of the upgrade.